Someone who can manage a Claude Platform workspace's members and settings may still be unable to bring a service account into it. That step depends on the organization role too: the person must be an organization admin, or an organization developer holding Workspace Admin in that workspace. An eligible member opens `platform.claude.com/keys/service-accounts` in the Claude Console, where a workspace filter narrows the list to one workspace's accounts. The control to choose, found in an account's menu and on its own page, is **Add to workspace**.